After an MCP client submits input to a running task, it learns the new state by making a follow-up `tasks/get` read, at the price of one more round-trip per round of input. Tasks that never need a client request never pay it. This pattern exists because SEP-2663, the Model Context Protocol Tasks Extension proposal of 2026-04-27 (Final, retained as a historical design record), makes `tasks/update` ack-only. Returning an embedded `Task` state object from `tasks/update` would bring back the non-idempotency that the read/write split avoids.